**Supported-capabilities variables ignored behind `ANTHROPIC_BASE_URL`**

*Q: I've used the `ANTHROPIC_DEFAULT_*_MODEL_SUPPORTED_CAPABILITIES` variables with Bedrock before. Can I use them to describe the models on our `ANTHROPIC_BASE_URL` gateway?*

No, Claude Code disregards them in that setup. These variables declare what a model supports, and they apply only when one of four provider configurations is in use:

- `CLAUDE_CODE_USE_BEDROCK`
- `CLAUDE_CODE_USE_VERTEX`
- `CLAUDE_CODE_USE_FOUNDRY`
- `CLAUDE_CODE_USE_MANTLE`

Your earlier Amazon Bedrock configuration was on that list, which is why the variables applied there. A gateway reached through `ANTHROPIC_BASE_URL` isn't on it, so setting them there changes nothing.